Diego's test-fixing agent already runs its shell commands inside a sandbox, yet those commands still are not approved automatically. He would like an unattended overnight run to execute the test suite without approval getting in the way.

The Python Agent SDK's `SandboxSettings` has a key for this: `autoAllowBashIfSandboxed` auto-approves Bash commands when the sandbox is enabled. Its default is `False`, so Diego has to turn it on alongside `enabled`:

```python
from claude_agent_sdk import ClaudeAgentOptions

options = ClaudeAgentOptions(
    sandbox={
        "enabled": True,
        "autoAllowBashIfSandboxed": True,
    }
)
```

The version matters for anyone relying on the default. The `False` default requires Python SDK v0.2.182 or later. A teammate on an older release who wants auto-approval off should write `"autoAllowBashIfSandboxed": False` explicitly or upgrade.